Before a Monday meeting, an equity research analyst wants to collect every figure needed on a buyer and the company it may purchase.

The merger-model skill, in the investment-banking plugin of Anthropic's anthropics/financial-services repository, tells Claude what to gather in its first step. For the acquirer, the list is company name, current share price, shares outstanding, LTM and NTM EPS (both GAAP and adjusted), P/E multiple, pre-tax cost of debt, tax rate, cash on balance sheet and existing debt. LTM means last twelve months, NTM means next twelve months, and EPS is earnings per share.

The target's list is shorter: company name, current share price and shares outstanding (if public), LTM and NTM EPS or net income, and enterprise value or equity value. If the target is private, the analyst can supply net income in place of EPS.